**Will unlisted members vanish if I pass `configs`?**

*I want to adjust one action in Claude's computer use toolset. If `configs` names only that action, do I lose the other sixteen?*

No. On a `computer_toolset_20260801` entry, `configs` is an object keyed by member name, and any member that you leave out keeps its defaults. Each member (an individual action such as `hold_key` or `scroll`) takes two settings. `enabled` starts as `true` for all 17 members, and `zoom` is no exception. `defer_loading`, which is used with tool search, starts as `false`.

This entry disables `hold_key` and leaves the remaining 16 members enabled:

```json
{
  "type": "computer_toolset_20260801",
  "configs": {
    "hold_key": { "enabled": false }
  }
}
```